Bad news reached a small studio that makes a trivia-night question writer: Anthropic turned down its app. The developer fixes a few things, goes looking for a way to resubmit, and worries that the pubs piloting the tool have been dropped.

For a Linked billing app in the Claude Platform OAuth beta, a **Not approved** status means that Anthropic reviewed the app and didn't approve it, and the developer can't publish it again on his own.

The pilot isn't affected. Test users, the named people allowed to link before an app is live, hold on to their connections after a **Not approved** result, exactly as they did during the review. He can also keep adding and removing people on the **Test users** list in the Claude Console. Removing someone needs care, since it ends every connection to the app that the person approved.